An endpoint engineer at a university uses Microsoft Intune and has two groups of Windows machines. Faculty laptops should keep Claude current on their own, while lab computers must not update the app automatically.

For Claude Desktop on third-party (3P), which is Claude Desktop with a managed configuration for third-party inference, the Intune method for the `.msix` package depends on auto-update:

* **Auto-update enabled** (faculty laptops): deploy the package as a Win32 app, use Anthropic's install and detection scripts from https://downloads.claude.ai/releases/enterprise/intune/Claude-Intune-README.md, and set **Install behavior** to **System**.
* **Auto-update disabled** through the `disableAutoUpdates` key (lab computers): deploy the package as a line-of-business app in device context, and assign it to a device group.

Both methods provision the package for all users of each device, and users get the app after they next sign in to Windows.